**I'm moving a chat app to Claude Opus 5.6 and need to edit my system prompt and tool definitions. Can I push those edits to conversations that are already underway?**

The safer route is to apply them in new conversations. During a migration to Claude Opus 5.6 on the Messages API, any step that changes `system` or `tools` belongs in conversations that begin after the change. To apply such an edit in a conversation that is already running, you might need to drop the failing blocks.

The field names vary by SDK. The system prompt is `system_` in Ruby and `System` in C# and Go, and the tool list is `Tools` in C# and Go.